The Common Room plugin's compose-outreach skill, found in Anthropic's knowledge-work-plugins repository, sets two prohibitions for Claude in a single sentence: "Never reference a signal that Common Room or web search didn't return, and don't offer enrollment without a real hook." A hook is the specific, recent and relevant signal that a message is built around, such as a community question the contact asked or a new hire wave. Enrollment means adding the contact to a sequence, which sends real outreach on that sequence's schedule.